A tech lead watched her last project double in size because sales, design and executives each assumed their favorite extra was included. For the next feature she wants the boundaries written down before coding starts.

The write-spec skill, in Anthropic's product-management plugin, gives this its own section of the product requirements document (PRD), called Non-Goals. According to the skill, a PRD should list 3-5 things the feature explicitly will not do, including adjacent capabilities that are out of scope for this version. Each non-goal carries a brief explanation, with reasons such as not enough impact, too complex, a separate initiative or premature.

The skill's stated rationale is that non-goals "prevent scope creep during implementation and set expectations with stakeholders." A PRD she generates with `/write-spec` includes this section.